**When the CLI and the IDE can't meet on loopback**

A developer has a remote-IDE setup in which the Claude Code CLI can't reach her JetBrains IDE over loopback, the machine's own `127.0.0.1` address. She wants to know whether the plugin can listen more widely and what that costs.

The control is **Accept connections from all network interfaces**, under **Settings → Tools → Claude Code [Beta] → Networking (Advanced)**. It sets the interface that the plugin's `ide` MCP server binds to.

- **Disabled:** the server listens on `127.0.0.1` only and other hosts can't reach it.
- **Enabled:** the port is reachable from the local network, and session traffic and the auth token travel in cleartext when Claude Code connects over the network.

The setting exists for cases like hers and for WSL2 with default NAT networking. It is on by default on Windows.